An investigator receives the first half of a generated trial protocol from a colleague and asks whether it is ready to use. It came from Step 2 of the clinical-trial-protocol skill in the anthropics/healthcare repository, and the metadata file written at that step, `02_protocol_metadata.json`, says it is not. Its notes read:

```json
"notes": [
  "DRAFT for planning purposes",
  "Protocol foundation (Sections 1-6) completed",
  "Continue to Step 3 for intervention details",
  "Requires biostatistician review",
  "Requires IRB approval",
  "Requires FDA feedback",
  "Sponsor TBD items require completion"
]
```

The document is a draft for planning. It still needs review by a biostatistician, approval from the IRB, feedback from the FDA, and the sponsor's to-be-determined items filled in. The skill's README likewise says that its protocols are preliminary and do not constitute official FDA or IRB determination or approval.